**Local admin rights and Claude Code managed settings**

Local administrator rights are one limit on Claude Code managed settings, the policy an organization deploys to every developer's machine. A developer who is an administrator on the machine can edit the managed source itself. This is the reason MDM tooling can redeploy the profile or the managed settings file on a schedule. It is also why the HKLM registry and the macOS managed preferences domain exist.